**`Edit(path)` as the path rule for file-changing tools in Claude Code**

`Edit(path)` is the Claude Code permission rule that governs file changes by path, and `Edit` rules apply to all built-in tools that edit files. Use it whenever a path rule is meant for `Write`, `NotebookEdit` or the legacy `MultiEdit` tool, because path rules written under those names aren't matched. To deny changes under `docs`, write this in place of `Write(docs/**)`:

```json
{
  "permissions": {
    "deny": [
      "Edit(docs/**)"
    ]
  }
}
```